**ZDR status of the `thread` parameter**

The `thread` parameter on `/v1/messages` activates message threads, a beta feature in which the Claude API keeps a conversation for a short time between turns. Message threads are not eligible for zero data retention (ZDR). That ineligibility is confined to the feature itself: an organization that uses message threads sees no effect on its use of other ZDR eligible features. A thread's contents are held in memory and deleted no more than 1 hour after the thread's last use.